**`BetaGoogleManagedStorageBucket` and `BetaGoogleManagedStorageFailedCheck`**

`BetaGoogleManagedStorageBucket` and `BetaGoogleManagedStorageFailedCheck` are two objects in the Claude API's beta Google-managed data controls, which handle a user profile's keys and buckets for Claude on Google Cloud's Agent Platform. The first is the bucket configured for a region. The second describes a single check that a verification attempt failed.